A support engineer is sitting at a terminal with no application code handy. A colleague has asked whether the background job that reorganizes their Claude agent's memory store has finished, and has sent over the job's ID.

One curl command answers the question. The job is a dream, an asynchronous job that reads a memory store and past sessions, and the Claude API's Get a Dream endpoint retrieves it by ID. The engineer sets `DREAM_ID` to the `drm_...` value, sets `ANTHROPIC_API_KEY`, and runs:

```bash
curl https://api.anthropic.com/v1/dreams/$DREAM_ID \
    -H 'anthropic-version: 2026-10-21' \
    -H 'anthropic-beta: dreaming-2026-04-21' \
    -H "Authorization: Bearer $ANTHROPIC_API_KEY"
```

A 200 response carries a `BetaDream` object showing the dream's status, output memory store and token usage. The same command works for archived dreams. The Dreams API is in research preview, and its shapes may change without a deprecation period.